**My subagent instructions are way too long for the shell now. Could I move the bulk into a file and keep a short inline bit as well?**

A file works, but you can't mix the two. Claude Code's `--append-subagent-system-prompt-file` flag loads text from a file and appends it to subagent system prompts. It is the alternative to `--append-subagent-system-prompt` for text too long to pass on the command line:

```bash
claude -p --append-subagent-system-prompt-file ./subagent-rules.txt "query"
```

Because the file flag and the inline flag can't be combined, move your short inline part into `subagent-rules.txt` along with the rest. The file flag applies only in non-interactive mode, so keep `-p` in the command.